**Server `name` in the session event stream**

The `name` you assign in an `mcp_servers` entry is more than a configuration label. In Claude Managed Agents (beta), it is surfaced on the MCP tool events in a session's event stream, where MCP stands for Model Context Protocol. A server declared with `"name": "github"` shows up under `github` on those events. Names are unique within an agent, so the value identifies a single declared server.